**Recipe: a shell job that updates Bundle credentials through the Claude Tag API**

*Applies to the Claude Tag API beta, which only Claude Enterprise organizations can use.*

**You need**

- An Enterprise Admin API key. Your primary owner creates it in claude.ai at **Organization settings > API** (https://claude.ai/admin-settings/api-access). A key from the Claude Console fails here.
- The `write:claude_tag` scope, which covers every `POST` and `DELETE` endpoint. Add `read:claude_tag` if the job calls any `GET` endpoint, because write access doesn't include reads. These two are the only scopes that grant access.
- The ID of each credential and of the Bundle that holds it.

**Method**

1. Export the key as `ANTHROPIC_API_KEY`. It must belong to your organization as a whole. You pass no organization ID, since every request acts on the key's organization.
2. Define the headers that cURL has to send on all requests, plus the one for JSON bodies:

```bash
always=(
  -H "x-api-key: $ANTHROPIC_API_KEY"
  -H "anthropic-version: 2026-10-21"
  -H "anthropic-beta: experimental-claude-tag-2026-10-21"
)
with_json_body=("${always[@]}" -H "content-type: application/json")
```

3. Fill the path. A credential ID begins with `apc_` and goes in `{credential_id}`. If the job later handles domain entries, their IDs begin with `apr_` and go in `{domain_id}`.
4. Log the response. It contains the changed resource even when the key has only the write scope.

**If it returns `404`**

When all requests fail this way, check the `anthropic-beta` line first. Without it, the API responds as if the endpoint didn't exist. When a single valid credential or domain entry ID fails, check whether the Bundle named in the path holds it.